Litigation Legal is a Claude plugin that adapts to in-house, firm associate, or solo practice. Anthropic's Claude for the legal industry guide lists ten tasks for it: matter intake, portfolio tracking, legal holds, demand letters, subpoena triage, chronologies, depo (deposition) prep, privilege logs, claim charts, and brief drafting. As a plugin, it is installed in Claude as one package for its practice area.